**Q: Quick worry from a newcomer: will Claude push my half-finished Softr app live on its own?**

According to Softr's listing in the Claude marketplace, publishing happens on your request. The listing's wording is that "Claude can preview the result and, when you ask it to, publish live." Previewing and publishing are two separate abilities of the Softr connector, the integration that gives Claude direct access to your Softr workspace. Claude can preview what it has built while the work is in progress, and going live is the step tied to you asking for it.